At an engineering firm, Claude Desktop is meant for coding only: `coworkTabEnabled` is `false`, `chatTabEnabled` is not `true`, and Code is on. The administrator never set `desktopHome` and wants to know whether staff will keep seeing only Code.

Claude Desktop v5.1231.0 (2026-11-10) changed how an unset `desktopHome` reads in exactly this setup. At launches after 12:00 PM PT on November 10, 2026, it reads as `off`, so people keep only Code. From 12:00 PM PT on December 17, 2026, it reads as `standard` there too. Versions 4.4212.0 to 4.23118.1 already read it as `standard` there at launches after 12:00 PM PT on November 10.

To avoid depending on dates and versions, she sets `desktopHome` to `off`, because a key set to `off` stays `off`. Where a configuration server sends the settings, she sets the key there too.